A bicycle-sharing operator needs a Python daemon on its depot server that waits around the clock and executes whatever shell or file commands its rebalancing agent issues.

For a `self_hosted` Claude Managed Agents environment, that daemon is the Python SDK's `EnvironmentWorker`, which polls for work, dispatches it and runs the tools. It needs the environment's ID and the environment key generated on that environment's Console page:

```python
import asyncio
import os
from anthropic import AsyncAnthropic
from anthropic.lib.environments import EnvironmentWorker


async def main() -> None:
    environment_key = os.environ["ANTHROPIC_ENVIRONMENT_KEY"]
    environment_id = os.environ["ANTHROPIC_ENVIRONMENT_ID"]
    async with AsyncAnthropic(auth_token=environment_key) as client:
        worker = EnvironmentWorker(
            client,
            environment_id=environment_id,
            environment_key=environment_key,
            workdir="/workspace",
        )
        task = asyncio.create_task(worker.run())
        await task


asyncio.run(main())
```

`worker.run()` loops until cancelled. Holding it as a task matters for shutdown: cancelling `task`, instead of killing the process, lets the worker stop its in-flight item and upload changed memory files. The SDK helpers require `/bin/bash` at that exact path.